A response class from the 0.x line of the `anthropic` Python SDK was dropped in 1.x, and projects may still refer to it in import statements or type annotations. Those references surface in searches for `LegacyAPIResponse`, the name of the removed class, and for `_legacy_response`. The places where code actually requests a raw response from the Claude API are a separate set of matches, found by looking for `with_raw_response`.